**Cleanup in `~/.local/share/claude/versions/`**

`~/.local/share/claude/versions/` is where the Claude Code native installer stores versions by default, and the installer deletes old ones from it on its own. It keeps the version the launcher points to, any version that a session on the same machine is running, and the two newest versions. The rest can be deleted. If the directory is on shared storage, a session on another machine that runs a deleted version loses its binary. With a custom launcher, Claude Code keeps every installed version and cleanup is left to you.